Before a design review, a biologics group leader asks which real drugs and drug candidates her team's small designed proteins will be compared with. The developability reference panel in the Binder Gauntlet back-tests (`binder-gauntlet/backtests.md`, anthropics/life-sciences) lists 16 marketed or clinical references, part of a panel of 24:

- anakinra, aprotinin, desirudin and ecallantide
- bivalent caplacizumab, and one single domain of caplacizumab
- ozoralizumab, vobarilizumab and brolucizumab
- the KN035 single-domain antibody
- the Fv (antibody variable region) constructs of atezolizumab, durvalumab, avelumab and BMS-936559
- Neoleukin-2/15
- the adnectin domain of taldefgrobep alfa

Several entries are domains or constructs of larger drugs. KN035, for example, is the binding domain of envafolimab, approved in China. The page reports descriptor ranges for these 16 separately from the ranges for all 24 references, and says that "Sixteen survivors validate no threshold."